**We have staff in several states, and I only asked about meal breaks in one of them. Am I right that the claude-for-legal wage-hour-qa skill won't hand me a rundown of every state?**

You're right. The wage-hour-qa skill in the employment-legal plugin of Anthropic's claude-for-legal repository answers for the relevant jurisdiction or jurisdictions, and it does not produce a 50-state survey unless you ask for one. Its answer format does leave room for one line noting that the answer differs in other jurisdictions in your footprint (the states and countries where you have employees) and whether those differences are material. If your question names no jurisdiction, Claude is told to ask, or to answer for the state with the most employees and note that choice. To get all 50 states, request the survey explicitly.